**Q: Files API and ZDR: eligible or not?**

Not eligible. ZDR stands for zero data retention, and the Claude Files API falls outside it. The feature is built around storage: you upload a file once and reference its `file_id` in later requests.

An uploaded file is retained until one of two things happens. Either it is explicitly deleted, using the Files API's delete operation, or it reaches its configured expiration. The file object has an `expires_at` field, which can be `null`, as in this excerpt of an upload response:

```json
{
  "id": "file_011CNha8iCJcU1wXNR6q4V8w",
  "expires_at": null
}
```

Delete files yourself when you're finished with them and don't want to wait for an expiration.